A junior developer at a knitting-pattern marketplace believes that Anthropic's own AWS identities will write straight into the company's bucket, and he starts drafting bucket permissions for them. A senior colleague stops him.

With customer-owned storage on Amazon S3 for Enterprise Frontier Safeguards (beta), access works in two stages. IAM roles in Anthropic's AWS account, with names starting `anthropic-storage-broker-` or `anthropic-review-broker-`, make two calls: `sts:AssumeRole` and `sts:SetSourceIdentity`. Those calls go only to the roles that this setup creates in the AWS account holding the bucket, and the setup files allow Anthropic's callers nothing else.

Anthropic's work in Amazon S3 and AWS KMS then runs as the setup's roles, which are principals in the marketplace's own account. He discards the draft and reviews those roles' policies in the setup file instead.